**The "Move report" and files left behind by a Claude Design move**

The "Move report" of a project moved from standalone Claude Design to Claude shows, under "Left out," which files didn't come along. Those files can't be moved later. They remain in the read-only copy in the standalone version and are deleted some time after that version closes on December 14, 2026. The project's .zip download includes them, so anyone who needs them should download it from the standalone version before the closing.